Compaction on demand (beta), compaction at a token threshold (beta) and a self-built summarizer can each leave a Claude conversation's recent turns verbatim while older turns are summarized. The threshold kind achieves this by pausing after compaction so that the turns can be reinserted. The approaches diverge on Claude models with preserved thinking: there, kept turns hold on to their thinking only with compaction on demand, and only when specific conditions are met.